By default, Claude for Government members can choose any folder as their project folder in Claude Desktop, which the admin portal shows as the value **Any folder**. Tenant administrators and organization owners who want to narrow that choice list the folders that members may select. The setting that controls this sits on the **Config** page and is named **Allowed workspace folders**.